"Comparing gross PayPal amount to net QB deposit" is an entry in the gotchas reference of the month-end-prep skill in Anthropic's small-business plugin, where QB stands for QuickBooks. It explains that QuickBooks often records the net bank deposit, after PayPal fees, while PayPal's transaction report shows the gross sale amount. Comparing gross to net will always show a discrepancy equal to the fee, and that gap is expected and correct rather than a reconciliation error.